Rule R7, "Within-level progressive scaffolding," appears in the social studies reference of Anthropic's `k12-lesson-differentiation` skill. It has each level's worksheet sequence tasks with progressive cognitive demand. For the below level, it sets a fade pattern for embedded scaffolds, meaning supports printed directly on the task:

| Task | Embedded scaffolds | Pattern |
|---|---|---|
| Task 1 | Up to 2 | Scaffolded |
| Task 2 | Up to 1 | Guided |
| Task 3+ | 0 embedded | Independent |
| Exit ticket | 0–1 | Mastery check |

The stated goal is a true fade (2 → 1 → 0) rather than cosmetic variation across uniformly dense tasks.